When the person who can accept Anthropic's terms isn't you, you need a link to send them, and the AWS CLI route for requesting Amazon Bedrock zero data retention (ZDR) for your customers gives you one. The CLI is also the answer to a console that lacks the program or won't let you request access, and to a large number of accounts. Whichever route you take, a single request per AWS account is enough, with no repetition across regions. Hold it until that admin is available.